**Looking at Claude IDs on Amazon Bedrock, some end in `-v1:0`, one ends in `-v1`, and others just stop. How do I tell which ending goes with which model?**

There are three cases:

| Models | Ending | Example |
|---|---|---|
| Dated models before the Claude 4.6 generation, on `bedrock-runtime` | `-v1:0` | `anthropic.claude-haiku-4-5-20251001-v1:0` |
| Claude Opus 4.6 | `-v1` | `anthropic.claude-opus-4-6-v1` |
| Claude Sonnet 4.6 onward | none | `anthropic.claude-sonnet-4-6` |

Claude Opus 4.6 was the last Bedrock ID to include `-v1`; Anthropic dropped the suffix starting with Claude Sonnet 4.6.

All of these are base model IDs. On the `bedrock-runtime` endpoint, you also put an inference profile prefix such as `global.` or `us.` at the front when calling the model.